Claude Code Action's Workload Identity Federation inputs, `anthropic_federation_rule_id`, `anthropic_organization_id`, `anthropic_service_account_id` and `anthropic_workspace_id`, hold identifiers. They are not credentials. For that reason the values, such as an `fdrl_...` rule ID or a `svac_...` service account ID, can be written straight into the workflow file or kept in repository variables.